**"Claude API adds ramp limits" (Anthropic changelog entry)**

"Claude API adds ramp limits" is an entry in Anthropic's changelog on claude.com, filed under the Engineering department and the API account type. It announced that the Claude API enforces ramp limits, which cap how fast an organization's token usage on a model can grow. The entry described the limits as rolling out to Claude API organizations at the time it was published.